**Reading Not proven after the TXT record is in place**

A reading of **Not proven** that persists after the DNS TXT record was added tells the developer of a Linked billing app (Claude Platform OAuth, beta) that the DNS change isn't in effect yet. Such a change can take up to 48 hours. Close the dialog box and return later, then either publish again or, for a live app, repeat the same edit. Until the record expires, the Claude Console hands out the identical one.